During a sales demo, a presenter plays a product video with sound and wants to silence the clip for a moment so he can talk over it, without ending what he is showing. The team building the demo tool on the Zoom Video SDK for Web also wants the interface to know the current state of that sound.

The media stream object has three methods for this. `getShareAudioStatus()` returns the status of the audio that accompanies a screen share. `muteShareAudio()` silences the shared audio, and `unmuteShareAudio()` brings it back; both are awaited.

```javascript
const audioStatus = stream.getShareAudioStatus();
console.log('Share audio:', audioStatus);

await stream.muteShareAudio();   // Mute
await stream.unmuteShareAudio(); // Unmute
```

The `stream` object comes from `client.getMediaStream()`. The partner-built Zoom plugin's screen-share guide shows these calls next to a share started with `audio: true`.